Enterprise Frontier Safeguards (EFS), Anthropic's beta Zero Data Retention offering, is obtained for your organization's own use in three steps:

1. Open the Programs page in the Claude Console (https://platform.claude.com/settings/programs). If **Enterprise Frontier Safeguards** isn't shown, apply for it.
2. After Anthropic confirms that your organization is eligible, an Organization Admin accepts the terms from the Programs page.
3. Follow the EFS setup guide for your platform.